**Worked example: why three answers passed and one failed**

In the recorded run of the Claude Cookbook guide "Retrieval augmented generation" (July 2, 2024), Claude 3.5 Sonnet acted as judge, comparing answers from Claude 3 Haiku with reference answers. Four verdicts show its standard: extra material was harmless unless it contradicted the reference, while missing critical elements failed the answer.

**Question 16, pre-filling a response: `true`.** The answer said that, for Claude 3-era models, the Text Completions API took the pre-filled part of Claude's response inside the prompt, whereas the Messages API continued from a final input message with the `assistant` role. Added remarks on streaming did no damage.

**Question 18, success metrics: `true`.** Both answers named F1 score, accuracy, precision, recall and improvement over a baseline, with targets drawn from industry benchmarks, prior experiments, AI research and expert knowledge. Extra metrics such as perplexity were accepted.

**Question 21, Voyage AI embeddings on AWS Marketplace: `true`.** All five steps were present: subscribe to the model package, agree to the terms, get the Product ARN (the AWS identifier) for your region, create a JupyterLab space in SageMaker Studio, then upload and follow Voyage's notebook. Mentions of the HTTP API and Python package counted as additional options.

**Question 22, JSON output through tool use: `false`.** The answer covered JSON formatting in general terms and omitted three requirements of the reference, which was written for Claude 3-era models:

1. Provide a single tool.
2. Set `tool_choice` so that the model is explicitly told to use that tool.
3. Write the tool's name and description from the model's perspective.